A wedding photographer already uses green in Gmail for confirmed bookings, and the automatic tag for her invoices and receipts is green too. She wants a different color for financial mail so that the two are easy to tell apart.

The tag is the 'finance' label created by the Accounting Email Listener, the Python script in the email-agent demo of anthropics/claude-agent-sdk-demos. Its color is set in the `create_or_get_label()` method of `accounting_email_listener.py`:

```python
'color': {
    'backgroundColor': '#16a765',  # Change hex color
    'textColor': '#ffffff'
}
```

The `backgroundColor` value `#16a765` is the label's green, and `textColor` is set to `#ffffff`, which is white. To pick another color, she edits the hex value of `backgroundColor` in that method.